**Q: I'm new to the TRES Finance plugin for Claude Code. If I ask it to hook up my exchange accounts, what does the process look like from start to finish?**

That job belongs to the exchange flow of the plugin's `tres-wallets-upload` skill, which connects exchange accounts to Tres Finance in six steps, labelled EX-1 to EX-6:

1. EX-1: show the integration guide and let you pick an exchange.
2. EX-2: fetch the credential fields that the chosen exchange requires.
3. EX-3: collect your credentials in conversation.
4. EX-4: add the account to a queue.
5. EX-5: ask for your final confirmation.
6. EX-6: create the queued accounts in a batch.

The skill describes itself as a strict sequential checklist, and it instructs Claude not to skip, merge or reorder steps.